**How does Claude Tag decide which requests get a credential?**

*We gave Claude Tag an API key. What determines whether that key is attached to a given outbound call?*

The credential's rule determines it. Agent Proxy is the network layer that injects credentials into Claude's outbound requests, and Anthropic runs it for Anthropic-hosted environments. A rule is the set of match conditions that Agent Proxy checks against each outbound request. Every credential in Claude Tag has a rule, and that rule decides which requests the credential can be attached to. When a request matches the rules an admin set, Agent Proxy adds the credential at the network boundary, outside the sandbox.